Renewal season is approaching, and a procurement manager has two questions about the contracts her company keeps in Ironclad. Which of the big framework agreements run out soon? And which supplier deals contain a clause allowing termination for convenience? She is unsure whether such questions need special search syntax.

With Ironclad Contracts, a Claude marketplace plugin, ordinary wording is enough, because Ironclad's MCP server lets Claude search the contract repository and workflows in plain language. The plugin's listing offers two sample requests that match her needs closely. One is "which MSAs are expiring in the next 90 days", which asks about a contract type and a time window. The other is "show me vendor agreements with termination for convenience clauses", which asks about a contract type and a particular clause. Ironclad says questions like these return the right contracts and answers instantly.